**Confirming data availability before a financial analysis with Claude**

A data availability check is a preliminary question to Claude about what its financial integrations can actually retrieve. It matters because different companies report different metrics, and not all historical data may be available. An example is "What operational metrics does Daloopa have for Spotify?", where Daloopa is the integration focused on SEC filings and fundamentals. Asking this first saves time and lets you adjust your analytical approach to the data that is accessible.